# The memory store list item on Amazon Bedrock

Every entry returned by the Claude API's beta List Memory Stores (Amazon Bedrock) endpoint, `GET /anthropic/v1/memory_stores`, carries eight fields: `type`, `id`, `name`, `created_at`, `updated_at`, `archived_at`, `created_by_me` and `resource_arn`. The `type` is always `"memory_store"`. The other seven fall into three groups.

**Identity.** The `name` is a human-readable label. The `id` is the store's unique ID and is the value used to attach the store to a session. It follows the pattern `^memstore_(local_)?[0-9A-Za-z]{24}$`, which means the prefix `memstore_`, an optional `local_`, and 24 letters or digits, as in `memstore_01Wf3kQ8tZxB2mVr7HcJ4aNd`. The `resource_arn` is an Amazon Resource Name (ARN) for the memory store itself and not for an IAM role. It never changes and runs to 512 characters at most. A store that was created without one reports null in this field.

**Time.** Three date-time fields describe the store's life. `created_at` records its creation and `updated_at` records its last change. `archived_at` holds the moment of archiving and stays null for a store that hasn't been archived. Archiving touches `updated_at` as well, but only the first time the store is archived.

**Authorship.** The boolean `created_by_me` is relative to whoever sent the list request. It is true when that caller created the store and false otherwise, so two different callers listing the same store can see different values in this field.